**Does a Claude async tools loop need a rewrite for a beta feature?**

No rewrite is needed in Python or TypeScript. The code that starts slow work, holds `wait` calls and sends late results stays as it is. Two things change: the `create` call becomes `client.beta.messages.create`, sent with the beta feature's header, and the annotations take their beta names, such as `BetaToolResultBlockParam` in Python or `Anthropic.Beta.BetaToolResultBlockParam` in TypeScript. The change is small because both SDKs include the wait tool and the `status` field in their beta types.